`confirm` is the computer toolset option that Anthropic's Computer Toolset Quickstart uses to approve the model's calls. The `run` script (`run.py` / `run.ts`) uses it to show the user each call before any action other than a screenshot, and the call runs only if the user answers `y`. The `exercise` script (`exercise.py` / `exercise.ts`), which drives the same toolset without a model, passes a `confirm` that approves every call.